Patterns in rules for Anthropic's hookify plugin are written in Python regex syntax. The hookify README's tips are to use `\s` for whitespace, escape special characters (`\.` is a literal dot), use `|` for OR as in `(foo|bar)`, and use `.*` to match anything. Its example patterns include these:

```
rm\s+-rf
console\.log\(
(eval|exec)\(
chmod\s+777
```

They match rm -rf, console.log(, eval( or exec(, and chmod 777 respectively.